**Exporting projects full of large files**

Piotr, a video producer on a third-party deployment of Claude Desktop, had been splitting up big project files by hand before exporting his work. Once, a single unreadable sub-folder left a whole project's files out of the export.

Both problems concern the export controlled by `claudeAiImport.exportEnabled`. For third-party deployments, v6.6395.0 (2026-11-17) removed the 100 MB limits on project files, attached files and output files in an export. An export can hold up to 20 GB of files, which is the most that an import accepts. A file or sub-folder that can't be read no longer leaves out all of a project's files.

On that version, Piotr can stop trimming files to fit 100 MB. The figure to watch is the total, which he keeps within 20 GB.